**Who decides when a plugin drafts an employment memo**

Review, verification and the final decision stay with a lawyer, while software handles the reading of documents, the application of the playbook, the spotting of issues and the drafting of the memo. Under this arrangement, whatever the software produces counts as a draft awaiting attorney review and never as a legal conclusion. Anthropic sets out this division of labor in the README of its Employment Counsel Plugin, `employment-legal`, in the GitHub repository anthropics/claude-for-legal.